**`stop_reason` and the tool runner's loop**

`stop_reason`, a field on each message, drives iteration of the Anthropic Python SDK tool runner created by `client.beta.messages.tool_runner()`. With `tool_use`, the runner executes the requested tools and sends their results back. With `pause_turn` or `compaction`, it returns the turn unchanged so that the server can resume it. Any other stop reason ends iteration: the runner yields that final message and runs no tools.